An operations lead at a language-learning app is filling in a maintenance calendar. One entry is blank: when does the signing authority that the team generated for its claude.ai connection need attention? The first guess is a reminder one week before expiry.

That reminder would come too late. For an MCP tunnel in Claude Enterprise that uses the "Your own CA" option (`caSecret: tunnel-ca` in the Helm chart's `values.yaml`), the certificate authority (CA) is created by an `openssl req` command with `-days 1825`, which gives it a life of 5 years. You replace this CA more than 90 days before it expires.

The lead therefore works out the expiry date, 1825 days after creation, counts back more than 90 days, and schedules the replacement no later than that point.